A developer's report of Claude add-on usage worked until she broke it out per person, and now it returns 400. Her client always asks for alphabetical sorting explicitly.

On the Claude API's beta Get Plugin Usage endpoint, `GET /v1/organizations/analytics/plugins`, `order_by` accepts `plugin_name` (the default), `distinct_user_count`, `install_count` or `invocation_count`, and an unsupported value returns 400. A second rule caught her request: sending `order_by=plugin_name`, or sending `order` without `order_by`, returns 400 when the request also has `group_by[]` or a filter on `product`, `rbac_group_id` or `user_id`. She can drop both sort parameters or sort by a metric:

```
GET /v1/organizations/analytics/plugins?date=2026-04-08&group_by[]=user_id&order_by=invocation_count
```